Gerald, a paralegal at a two-lawyer firm, has a signed letter on his desk from a client, a cookbook author who believes a Claude user is infringing her recipes' text. The firm prefers paper, and Gerald needs to know exactly what to put on the envelope.

Anthropic accepts copyright infringement notices about Claude users by mail, and the address is:

Anthropic PBC
548 Market Street
PMB 90375
San Francisco, CA 94104-5401
Attn: Legal / Copyright Agent

The phone number listed with that address is (415) 326-6303. Gerald should copy every line, including PMB 90375 and the attention line for Legal / Copyright Agent. Mail is one of two submission channels. The other is the form linked in the Anthropic Privacy Center article on reporting copyright infringement, which the firm could use if it chose to file online.